Two AWS gems with nearly identical names confuse the developer of a Ruby app for community choirs, which will use Claude Opus 4.6 on Amazon Bedrock to write concert program notes. She added `aws-sdk-bedrock` and assumed the setup was complete.

The base setup for the Anthropic Ruby SDK on the `bedrock-runtime` endpoint uses the other one, `aws-sdk-bedrockruntime`:

```ruby
# Gemfile
gem "anthropic", "~> 1.0"
gem "aws-sdk-bedrockruntime"
```

The gem she picked, `aws-sdk-bedrock`, is AWS's Bedrock client. It is added only for Anthropic's example that lists available models, as the extra line `gem "aws-sdk-bedrock"`.

The `~> 1.0` constraint has a purpose too. It holds the `anthropic` gem on the last major version before API version `2026-10-21`, which Claude models numbered 4.6 or lower don't support on Bedrock and which can cause a 400 error.